A genealogy site wants two weeks on a new server release before it commits, with the freedom to step back without losing the family-tree notes that its agents wrote in the meantime.

For self-hosted Claude Managed Agents 0.20.0, that calls for setting `workflows.enabled` to `false`. The release turned dynamic workflows on by default. An agent whose `multiagent` type is `multiagent_20261001` can begin a workflow run unprompted, and a single run can start up to 1,000 agents. After the first run, rolling back is possible only by restoring a backup, which discards everything written since.

Server settings go under `server.config` in the server values file on Kubernetes, or in `compose.config.yaml` on Docker Compose. Put this one in the new release's files only, because the old release doesn't start with a setting that it doesn't support. If the site leaves workflows on, it should limit what a run spends.